**Q: If I give a Claude model the advisor tool and feed it really hard science questions, it has to escalate eventually, doesn't it?**

Not necessarily. Including the advisor tool (beta) makes a stronger model available to the executor, the model doing the work, but doesn't guarantee a call. Without a call there is no benefit.

Anthropic tested this on GPQA Diamond with a Claude Opus 5.5 advisor and no system prompt asking for consultations. Claude Haiku 5.5 at its default `medium` effort and Claude Sonnet 5.5 at its default `high` effort consulted on none of the 198 questions, in two runs each. Scores stayed within run-to-run noise of each model alone, yet cost per question rose 12% for Haiku 5.5 and 25% for Sonnet 5.5.